**Five behaviors to watch for in Claude Fable 5.2 agents**

A turn that ends before the work is done, an unneeded request for approval, a stretch of silence, more delegation than the task calls for, and code appended where a restructuring was wanted: these are the five behaviors to record when moving an agent to Claude Fable 5.2. The way to find out which ones affect your system is the observation step of the migration, in which you run your longest agentic tasks and note where each behavior appears.